**Q: Our plugin's skill tells Claude to open reference files that ship with the plugin. We restrict Claude Desktop to a few project folders, and the plugin is installed somewhere else. Will the skill still work, and could Claude modify the plugin?**

For certain plugins the reads work, and Claude's editing tools stay blocked. In Claude Desktop Code sessions, `allowedWorkspaceFolders` lists the folders that Claude's file tools are kept inside. A plugin's install folder can be an exception: Claude's Read, Grep, and Glob tools can read it even when it is outside that list.

Which plugins qualify depends on whether the session is local or over SSH, and on the `disableSideloadFlags` setting. Some also need a minimum Claude Desktop version. Claude's Write and Edit tools are still refused in those folders.